**Organization namespaces in the MCP Registry**

The organization namespace `io.github.<orgname>/*` on the official Model Context Protocol (MCP) Registry, currently in preview, is granted only to an Owner of that GitHub organization. The registry checks the membership role and gives the namespace only to admins, so ordinary membership is no longer sufficient. The rule keeps people who merely belong to an organization from publishing or overwriting servers under its name. By contrast, the personal namespace `io.github.<your-username>/*` is always granted by GitHub authentication.